The procurement officer at a research institute gets a request from several scientists who want Claude to search peer-reviewed papers. The institute already pays for Wiley journals, so he assumes nothing more needs to be bought.

That assumption holds only for a while. The tool the scientists want is the Scholar Gateway integration by Wiley, a remote connector for Claude that is in beta, and access depends on the Wiley subscription. Existing subscribers to Wiley journals, like this institute, need to upgrade their subscription following a trial period to allow AI access. An organization that has no Wiley subscription yet is in a different position: as a new subscriber it needs to subscribe, subject to a trial period. He should therefore plan for an upgrade after the trial. Wiley's MCP Server Documentation gives more detail on access.